Code intelligence plugins in Claude Code, which connect Claude to a language server, have three known symptoms of trouble. The server may fail to start: the **Errors** tab of `/plugin` shows `Executable not found in $PATH`, or Claude never reports diagnostics for the language. Memory use may be high, rising while the server indexes the project. In a monorepo, diagnostics can be false positives that report imports as unresolved when they aren't.